A freelance developer's chat tool already shows the names of the files that a Model Context Protocol (MCP) server shares. When a user clicks one, though, the tool has only a label and an address, with nothing to hand to the model.

Listing resources describes them; getting the actual contents takes a `resources/read` request. Under the MCP 2026-07-28 specification, the client puts the resource's `uri` in `params`:

```json
{
  "jsonrpc": "2.0",
  "id": 2,
  "method": "resources/read",
  "params": {
    "uri": "file:///project/src/main.rs"
  }
}
```

Each MCP resource is uniquely identified by its URI, so the address of the clicked item is what the tool sends. The read operation supports caching. This sample omits the `_meta` request metadata for brevity, and the tool's real request MUST include the required `_meta` fields.